A team that wants to set limits on an agent's actions, and later review what the agent did, can use NVIDIA OpenShell as the runtime for a self-hosted sandbox in Claude Managed Agents. Anthropic described this option as a public beta in its Claude changelog on Sep 28, 2026. The same entry notes that agents built with Claude Managed Agents already work in isolated sandboxes, and that OpenShell can now be the runtime for a self-hosted one.